**Decision guide: cloud or self-hosted environment for a scheduled deployment**

A scheduled deployment in Claude Managed Agents (beta) starts agent sessions on a cron schedule. Every deployment needs an agent configuration and an environment configuration, and it may also take files, GitHub repositories, memory stores and vaults. The type of environment decides which of those optional resources are usable.

*Does each run need files or a GitHub repository?* Choose a cloud environment. The `file` and `github_repository` resource types require one, so a deployment aimed at a self-hosted environment cannot use them.

*Does a self-hosted deployment need a memory store?* That combination is supported: memory stores attach to deployments that target self-hosted environments.

*Which tool attaches that memory store?* Use the API or the SDK. The deployment form in the Claude Console currently has no memory store option for self-hosted environments. The missing option is a limit of the form, and the deployment itself accepts the resource.

*How does data retention differ?* Scheduled deployments are ineligible for zero data retention (ZDR), with an exception for self-hosted Managed Agents under Legacy ZDR. Sessions hold state, and a transcript remains until you delete it.

| Item | Self-hosted environment |
|---|---|
| Memory stores | Allowed, attached through the API or SDK |
| `file` resources | Unavailable, cloud environment required |
| `github_repository` resources | Unavailable, cloud environment required |